# Timeline of a `/ramp` Onboarding Session

The `ramp` skill, part of the legal-clinic plugin in Anthropic's anthropics/claude-for-legal repository, onboards new law clinic students in about twenty minutes. The student can pause at any time, and the parts run in this order.

**Part 1: This clinic (5 minutes).** Claude covers five topics from the clinic's configuration and handbook:
- practice areas, including where to refer out-of-scope issues;
- clients: who they are, what they face, their languages;
- jurisdiction: courts, judges, local quirks;
- case management: tracking, file locations, what a well-documented case looks like;
- supervision: specifically what review happens before anything reaches a client or a court.

**Part 2: The commands (5 minutes).** Six commands are introduced: `/client-intake`, `/draft`, `/memo`, `/research-start`, `/status` and `/client-letter`. For each, Claude is told to explain what it does, what it explicitly doesn't do, and what the student verifies before relying on it.

**Part 3: Practice exercises (8-10 minutes).** The client is fake and the tools are real.
1. The student runs `/client-intake` and interviews Claude, who plays a made-up client in a hypothetical suited to the practice area. A debrief reviews what the intake caught, where the student should have probed deeper, and what gets flagged for the professor.
2. Working from that intake, the student runs `/draft eviction-answer` and says what is right, what is wrong, and what to change before the professor sees it. The draft is competent but not final.
3. The student runs `/research-start "habitability defense to eviction in [state]"`. Its citations are unverified on purpose, so the student picks one statute and explains how to verify that it is current and applies.

**Part 4: Verification habits.** This part comes after the exercises, ahead of the closing remarks.